**Giving tunnel traffic a forwarding target and a path to it**

Incoming requests need both a destination and a way to reach it. In the manual Docker Compose install of MCP tunnels on Claude Platform (research preview), no ingress rules are pushed, so the destination must be stated locally or cloudflared answers 503 to everything. The command `tunnel --no-autoupdate run --url http://localhost:8080`, run with `TUNNEL_TOKEN` in the environment, states it through the `--url` flag. That localhost address lands on the proxy because cloudflared shares the proxy's network namespace, which is the job of `network_mode: "service:mcp-proxy"`.